`unrestricted` and `limited` are the two network modes for cloud sandboxes in Claude Managed Agents (beta). A cloud sandbox is the isolated Linux container, on Anthropic-managed infrastructure, in which an agent works when its environment is of the `cloud` kind. The mode is set on each environment, so network access is a configurable property rather than one fixed value shared by all cloud sandboxes.